An infrastructure lead runs Claude Code's self-hosted runner on her company's Linux servers. She has two wishes: to use her team's Claude Tag configuration on those machines, and to keep sandboxed shell commands from seeing the real session token.

Claude Code 2.1.353 addressed both. Claude Tag configurations are now supported on self-hosted environments through `claude self-hosted-agent-proxy`, which is in public beta and for Linux.

For the token, the release added the runner flag `--hide-token-from-sandbox`. It gives commands in the Bash sandbox a stand-in for the session token. The flag is not available on Windows, which doesn't affect her Linux servers.